**Q: Gmail and Drive MCP servers behind our own gateway. Do file uploads still work in Claude Desktop on 3P?**

They do, on one condition: the gateway must pass on the names and descriptions of Google's tools. If it does, Claude can send files to Google's Gmail and Drive servers behind it.

The usual requirements for sending files to these servers apply too. Devices need Claude Desktop 20.10192.0 or later, the server needs an entry in `managedMcpServers` (the MCP connectors an administrator deploys), and `mcpFileUploadsEnabled` must be `true`. That key is off by default, and it doesn't work in a HIPAA-ready organization on the Enterprise Admin Console or in Code sessions on an SSH host. Code sessions in WSL need 20.24353.0 or later.